Market scan is a research tool at World Wide Technology (WWT) that handles the research behind each customer engagement, giving sales engineers more time for the conversation itself. "We tried and failed twice to build that application," said Marc DeSantis, Senior Director responsible for WWT's AI Center of Excellence. Anthropic's case study reports that market scan came together on the third attempt, when business teams shaped it with Claude the way they needed it to look.